**Sizing input by character count**

*Beginner question. I only know my text's size in characters, around 2 million. Can Claude Opus 5.5 take that in?*

By the rough conversion, yes. Claude Opus 5.5 has a context window of 1M tokens, the units a tokenizer splits text into. On the current tokenizer, 1M tokens corresponds to roughly 2.5M Unicode characters, or about 555k words, so 2 million characters lands under the estimate.

Be careful with older rules of thumb you may find online. The current tokenizer was introduced with Claude Opus 4.7, and models before it fit about 750k words into 1M tokens. Applying that older ratio to Claude Opus 5.5 overstates its capacity by nearly 200k words. All of these conversions are approximate.